# How to set up App Attest for Claude for Foundation Models

App Attest is the way to ship an Apple app that calls Claude without embedding an API key or operating a proxy. It is an authentication mode of Claude for Foundation Models, the beta Swift package for Apple's Foundation Models framework (OS 27 betas, Xcode 27 beta). Each installation proves through Apple's App Attest service that it is a genuine, unmodified build of the app you registered. In return, Anthropic gives the device a short-lived access token, and usage is billed to your workspace.

**Before you start**, have your Apple Developer Team ID ready and confirm that you hold the admin role in your Claude Console organization.

1. Open the app target in Xcode and, under **Signing & Capabilities**, add the **App Attest** capability.
2. Go to the App integrations page of the Claude Console at `platform.claude.com/keys/app-integrations` and click **Create app integration**.
3. Name the integration and pick the workspace to bill from the **Workspace** dropdown menu.
4. Fill in the Team ID and at least one bundle ID, up to a limit of 32, then click **Create app integration**.
5. On the integration's **Overview** tab, copy the client ID, which has the form `clid_...`.
6. Pass that ID to `.appAttest(clientID:)` in the app:

```swift
ClaudeLanguageModel(
  name: .sonnet5,
  auth: .appAttest(clientID: "clid_...")
)
```

Step 3 deserves care for two reasons. An integration is tied to exactly one workspace, and that choice can't be edited afterward. The workspace also must not have Anthropic Human Review turned off, since App Attest doesn't work in such a workspace.